The quickstart's agent and session on a self-hosted Claude Managed Agents server are examples of resources created with the server API key. In the server's console, the webpage at its API address, any agent or session made with that key appears to administrators only. People with the `developer` or `user` role don't see it.